Helen leads the IT help desk at a regional publisher and is planning a rollout. Before she schedules the switch to one of the new cloud options for Claude Desktop, she needs to know whether the copies on staff laptops are recent enough.

The number to check is 19.9903.0. According to Anthropic's changelog entry of December 10, 2026, both Claude Platform on AWS and Claude Models on Google Cloud (Anthropic managed) are available starting in Claude Desktop version 19.9903.0. A second condition applies too: the providers are for organizations that run Claude Desktop on third-party (3P), which routes model inference through a provider the organization configures. Helen's publisher meets that condition, so her plan is to bring laptops up to 19.9903.0 first and then set `inferenceProvider` to `anthropicAws` or `anthropicGoogleCloud`.